**The connected folder and the cloud copy**

The folder you let a Claude Code cloud session use on your computer, through Claude Desktop, holds its own files. Those files are separate from the session's cloud copy of your repository. To bring cloud work into the folder, go through GitHub: when the folder is a clone of a GitHub repository that the session can push to, ask Claude to push its cloud changes and pull them into the folder.